**Payday is close, and I'm nervous about my payroll system erroring out halfway through. If that happens during plan-payroll, am I left with nothing?**

No, you still get a payroll you can run. The plan-payroll skill in Anthropic's Small Business plugin tells Claude to fall back to the run sheet path instead of aborting when the payroll system fails. The run sheet is a person-by-person breakdown for manual entry. A related case is a run that cannot be staged or synced into the books, because of blockers or missing write access. The final recap then says so, and Claude delivers the run sheet along with a journal-entry summary for the bookkeeper to key in. Which path applies is decided by the blocker check in `payroll-prep`, the skill that handles the third step of the chain.